**Preprocessing work on the input message**

Preprocessing is the part of Claude's request handling that operates on the input message only. It covers three steps: tokenizing the prompt, creating embeddings for each token, and adding context based on surrounding text. All three finish before Claude generates any actual response, and output generation follows as the fourth step. For developers using Claude with Amazon Bedrock, this preprocessing is the work that prompt caching stores and reuses.